**Q: What happens in the Claude Agent SDK when no hook, rule or mode decides a tool call?**

Claude Code calls your `canUseTool` callback for a decision. The callback is the sixth and last step of permission evaluation in the Claude Agent SDK, after hooks, deny rules, ask rules, the permission mode and allow rules, and it handles a request that none of those steps resolved.

The `dontAsk` permission mode is different: Claude Code skips this step and denies the tool, though a mod you installed can still approve some such calls. In the TypeScript SDK, the `permissionPrompts: 'none'` option, which requires Claude Code v2.1.259 or later, also keeps the callback from being called at this step.